The switch for renewable access is on, a climbing gym has just approved the route-description app, and still the developer has nothing with which to renew the gym's hour-long credential.

He has done half of the job. In Linked billing (beta on Claude Platform), a refresh token gets new customer access tokens without another approval, and obtaining one takes a setting and a request. Turning on **Offline access** on the app's **Permissions** tab merely allows the app to ask for the `offline_access` scope. The app must then actually ask, each time it sends a customer to approve, with both scopes:

```
billing:attribution offline_access
```

The gym can go through approval again with those scopes, without being unlinked. A request sent in the few minutes after a scope change can be refused with `invalid_scope`; wait and resend it.